# Rendering video in the Zoom Video SDK for Web: core concepts

Anthropic's knowledge-work-plugins GitHub repository contains a partner-built Claude plugin for Zoom, stored under `partner-built/zoom-plugin`. It is a plugin for planning, building and debugging Zoom integrations. Its video-sdk skill includes a guide devoted to one job: putting participants' video on a web page with `attachVideo()` in the Zoom Video SDK for Web.

The guide opens with what it labels a critical rule: "NEVER use `renderVideo()` - it's deprecated. Always use `attachVideo()`."

`attachVideo()` is a method of the media stream object. It takes a user ID and a quality level, it is awaited, and it resolves to a video element. The app then adds that element to a container in the DOM (the page's tree of elements) with `appendChild()`:

```javascript
const element = await stream.attachVideo(userId, VideoQuality.Video_360P);
document.getElementById('my-video-container').appendChild(element);
```

The second argument comes from the `VideoQuality` enum, a set of named numeric constants imported from `@zoom/videosdk`:

```typescript
import { VideoQuality } from '@zoom/videosdk';
```

Five levels are available, numbered from 0 to 4:

- `VideoQuality.Video_90P` has the value 0 and is the thumbnail level.
- `VideoQuality.Video_180P` has the value 1 and is low quality.
- `VideoQuality.Video_360P` has the value 2 and is standard quality.
- `VideoQuality.Video_720P` has the value 3 and is HD.
- `VideoQuality.Video_1080P` has the value 4, is Full HD, and requires webrtc mode.

Of these five, the Zoom plugin's guide marks `Video_360P` as the recommended default, and its basic rendering examples pass that level to `attachVideo()`.